**Our encryption key lives in Google Cloud KMS. What does the Claude API need from me to register it as an external key?**

Only two fields. Call `POST /v1/organizations/external_keys`, the endpoint that creates an external key config for your organization, and give `provider_config` a `type` of `"gcp"` and a `key_name`. For Google Cloud, `key_name` must be the full resource name of the Cloud KMS key.

Be careful if you also work with Azure Key Vault. The Azure config has a field with the same name, `key_name`, but there it holds the key's name within the vault. With `type: "gcp"`, supply the complete Cloud KMS resource name instead.